**Reading the agent JSON from an archive call on Bedrock**

The sample reply to archiving a Claude Managed Agents agent on Amazon Bedrock can be read in groups. Descriptive fields are `id`, `name`, `description`, `metadata`, `version` and `resource_arn`. Time fields are `created_at`, `updated_at` and `archived_at`. Configuration appears in `model`, `system`, `tools`, `skills`, `mcp_servers` and `multiagent`. AWS roles show up in `created_by` and `execution_identity`. The object's `type` is `"agent"`. Together these make up the example `BetaManagedAgentsBedrockAgent` of the beta Archive Agent endpoint.